# Design note: network paths and installed programs for Claude Desktop SSH remote sessions

Claude Desktop places a remote server and the Claude Code engine on the host of an SSH remote session. A network plan therefore covers the host as well as the user's device, and each host should be checked before anyone connects.

**Traffic from the host.** The host has to reach the organization's inference endpoint. If an OTLP collector is configured, the host has to reach that too. The engine also reports to the same Anthropic hosts as a local Code session unless telemetry is disabled. Those Anthropic hosts can be blocked without affecting the session.

**How the engine arrives.** The rule for `downloads.claude.ai` depends on the installer that the devices use. With the regular installer, devices must reach the address. The host fetches the engine from it when it can, and otherwise the device downloads the engine and uploads it to the host. With the offline installer, devices can go without the address for Linux x64 and arm64 hosts, but they need it for every other kind of host.

**Where the pieces live.** The SSH user's `~/.claude/remote/` folder on the host contains:

- `ccd-cli/`: the Claude Code engine
- `srv/<version>/`: the remote server
- `run/<id>/`: the server's socket, token, and log
- `plugins/<id>/`: plugins synced from the device
- `session-folders/`: the remote server's record of the folders that sessions have worked in